**Timeline of INC-2031, a fictional incident in Anthropic's On-Call Kit**

The On-Call Kit (GitHub repository anthropics/oncall-kit) is a reference implementation, not maintained and not accepting contributions, for putting Claude in a team's incident channel. It keeps invented incident threads as test fixtures under `test-fixtures/corpus/threads/`. One of them, `INC-2031.md`, is dated 2026-06-28 and carries the label "FICTIONAL — test fixture" in its heading. Neither the people in it nor the events are real.

The thread runs in this order:

1. **02:31.** Jordan Lee reports that a change that must fail unit tests "just merged green," asks whether tests are running at all, notes that no alert fired that Jordan can see, and tags @ci-oncall.
2. **Pickup.** Priya Shah takes the incident.
3. **Scoping.** Priya compares the failure rate by pipeline for 6 hours against the day before, using `sum(ci.test.failures) by (pipeline)`.
4. **Timeline check.** Priya looks at the releases feed and at merges to `ci/` paths in the last 2 hours.
5. **Log reading.** Priya pulls one full failure log from the log store and reads it rather than relying on the summary.
6. **Root cause.** Priya states it as "skip-filter over-match after refactor." A skip filter selects tests to leave out of a run, and after a refactor this one matched more than it should have.
7. **Fix.** The remedy is to revert the filter, and Priya reports "count recovered," asking Jordan to carry out the revert.
8. **+21 minutes.** Metrics are back to baseline, and Priya resolves the incident.

The failure in this story is silent: continuous integration (CI) showed a passing result, and a person noticed the problem before any alert did.